`conditions` is the frontmatter list that a hookify rule uses in place of a single `pattern` when it has multiple conditions. Every entry has a `field`, an `operator` and a `pattern`. The template in the hookify plugin's `/hookify` command uses `event: file` and combines two entries:

```markdown
---
name: {rule-name}
enabled: true
event: file
conditions:
  - field: file_path
    operator: regex_match
    pattern: \.env$
  - field: new_text
    operator: contains
    pattern: API_KEY
---

{Warning message}
```